**Q: My Stripe payouts arrive through a Xero bank feed, so they're already in the ledger and just need matching, right?**

Right. The Xero reference in the month-end-prep skill (Anthropic's Small Business plugin) notes that Xero customers commonly receive Square, Stripe and PayPal payouts through a bank feed. Such a payout already exists as a bank line, so the question is whether it has been matched, not whether a ledger line exists. Step 3 of the close searches the unreconciled bank transactions for lines whose payee or reference names Square, Stripe, PayPal or Shopify Payments. It lists them per processor as action items, for example: "Stripe: 4 payouts, AUD 3,180, unreconciled."